**Some of our people still pick Claude Sonnet 4.5 in Claude Desktop on Bedrock Mantle. Do their shell commands in Manual mode get the provider review too?**

Not in the main conversation. Claude Desktop 19.39161.1 or later asks the inference provider to review shell commands for Claude tab sessions in Manual mode, but on an earlier model Claude's main conversation doesn't request that review and sends no session details for it. Your `builtinToolPolicy` setting therefore decides on every command.

The earlier models are:

- the Claude 3 models, including 3.5 and 3.7
- Claude Opus 4 and Claude Opus 4.1
- Claude Sonnet 4 and Claude Sonnet 4.5

Claude Sonnet 4.5 is on that list, so check `builtinToolPolicy` to see how those users' commands are handled.